**On-call question: All I have is outbound traffic logs and a wiki page titled "Claude Models on Google Cloud". Which Google offering is this service hitting?**

The wiki title can't tell you, because "Claude Models on Google Cloud" with no parenthetical covers both the Anthropic managed offering and Vertex AI. The logs can. A host of `claude.googleapis.com` means Claude Models on Google Cloud (Anthropic managed). A host with `aiplatform` in it, for instance `aiplatform.googleapis.com`, means Vertex AI.

If you can open the code, the SDK client name confirms it: `GoogleCloud` in the name (`googlecloud` in Go) points to Anthropic managed, and `Vertex` (`vertex` in Go) points to Vertex AI. When neither clue is available, ask the team that owns the service which one they use.